Tired of clicking through confirmations, a mobile developer installs a plugin that approves Claude's tool calls for her in Claude Code. Some prompts still appear, and a command her project forbids is still rejected.

Her plugin is a mod, one that runs code inside Claude Code, and her session has the built-in guard loaded, as it is on a machine with managed settings or on `/login` credentials for a Team or Enterprise plan. When a user's mod approves a call from Claude under the guard, three outcomes hold by default. A call refused by a `deny` rule remains refused. A call that an `ask` rule would prompt for goes on prompting. A call blocked by a `PreToolUse` hook remains blocked. Which settings file holds the rule or hook makes no difference.